**Q: ffmpeg command to turn a raw Zoom Video SDK `.yuv` capture into MP4?**

The partner-built Zoom plugin's guide to the Zoom Video SDK for Linux uses this:

```bash
ffmpeg -f rawvideo -pixel_format yuv420p -video_size 640x360 -framerate 30 -i video.yuv -c:v libx264 output.mp4
```

The options before `-i` describe the raw input file `video.yuv`: `rawvideo` format, `yuv420p` pixels, a 640x360 frame size and a frame rate of 30. After the input, `-c:v libx264` selects the video codec, and the result is written to `output.mp4`.